Within 24 hours, a connected MCP tunnel client in Claude Enterprise makes its next connection, and that is when an edit to the organization's allowed addresses takes effect for it. The timing follows from when Anthropic looks at the address: as a tunnel client connects, and as setup runs. The list being enforced is the Claude IP allowlist.